**Q: I hand-wrote a wildcard permission rule for Claude Code so that it would stop asking about a family of commands, but the rule never matches. How should I go about getting the pattern right?**

Build the rule up incrementally from what Claude Code itself records, and leave the wildcard for last. Begin by approving the commands interactively when you're prompted. Approvals last only for the current session by default, so choose "always allow" to make them persist. Next, check what got written to your settings; persistent allow patterns belong under `permissions.allow` in `.claude/settings.json`. With real entries in front of you, generalize them into the wildcard form you wanted. The `/permissions` command also lets you manage rules interactively.